**Q: Our base agreement and one amendment contradict each other. I figured amendment-history would tell me which one wins. Will it?**

It won't. The amendment-history skill in the commercial-legal plugin of Anthropic's claude-for-legal repository does not determine which document controls when the base agreement and an amendment conflict, because that is a legal interpretation question. Instead it flags the conflict and routes it to Legal.

Unclear wording is handled in a similar way. The skill does not infer what an amendment means when its language is ambiguous. It quotes the language exactly and flags the ambiguity for Legal to resolve.